The binder-gauntlet step catalogue, the file `steps.md` in Anthropic's `life-sciences` GitHub repository, divides the design-and-screen loop for miniprotein binders into numbered steps and marks the hardware each one needs. It begins with step 0, target preparation, on the CPU. Step 1, backbone generation, uses the GPU, and step 2, sequence design, is a light GPU step. Step 3, complex re-prediction, runs on the GPU and takes the bulk of the time. Step 4, scoring, pose agreement and clustering, returns to the CPU.